**Proving that Claude Tag can sign in to your IAM role**

You can test a Claude Tag AWS role connection before the role has any permissions policy. Temporarily list `sts.amazonaws.com` in **Allowed hosts**, open a fresh thread in a Slack channel covered by the connection, and have Claude report the HTTP status from this command:

```bash
curl -sS -o /tmp/resp.txt -w '%{http_code}' 'https://sts.amazonaws.com/?Action=GetCallerIdentity&Version=2011-06-15'
```

If the answer is 200, the sign-in worked. Then delete the STS host from the list, because leaving it lets Claude issue any STS request under the role's credentials. The request used here is the STS `GetCallerIdentity` action.